The MCP Enterprise Interest Group produces no binding deliverables, because it is an Interest Group within the Model Context Protocol community. What it does produce, namely use cases, problem statements, and functional and non-functional requirements, is non-binding. The items that its charter plans are described as discussion outputs.